The `PostModelSwitch` hook in Claude Code (v2.1.251 or later) adds context for Claude after the session's model changes, but its outputs don't pile up across back-to-back switches. When the model changes several times before the next request is sent, Claude Code delivers only the output for the target model of the last switch. If a user moves from Sonnet to Opus and then back to Sonnet before typing a prompt, Claude receives the output for Sonnet and not the output for Opus.